**The `anthropic.session.turn` span**

`anthropic.session.turn` is a Claude API span, with `gen_ai.operation.name=invoke_agent`, that covers one Managed Agents turn on one thread (one agent's conversation), from running to idle. Its `anthropic.session.turn.stop_reason` equals the stop reason on the idle event: `end_turn`, `requires_action` or `retries_exhausted`. The parent is the request that started the turn, meaning `sessions.create` for `initial_events` and `sessions.events.send` for later messages and tool results. Since `sessions.create` returns as soon as the turn starts, the turn span outlasts that parent. API spans are beta, exist on the Claude API only, and require a telemetry destination.